**What does the cold-start-interview skill in Anthropic's ai-governance-legal plugin produce?**

It produces a practice profile, a written record of how one AI governance team works. The skill belongs to the ai-governance-legal plugin in Anthropic's claude-for-legal GitHub repository. It interviews the team and draws on three kinds of material: the team's AI policy, a reference impact assessment and its key vendor AI agreements. The result is saved as a Markdown file at this path:

```
~/.claude/plugins/config/claude-for-legal/ai-governance-legal/CLAUDE.md
```